`agent/custom_scripts/resume.docx` is the output path of Resume Generator, the Claude Agent SDK demo in the anthropics/claude-agent-sdk-demos repository. After the demo researches a person with web search and executes the JavaScript file it generated, the resulting resume is saved at that location. The file is a professional 1-page Word document.